**Q: What does the config look like for sending Claude Code tool-use events to an audit endpoint, with the bearer token coming from my environment?**

Use an HTTP hook on `PostToolUse`, the event that fires after a tool has run. Put this in your settings file:

```json
{
  "hooks": {
    "PostToolUse": [
      {
        "hooks": [
          {
            "type": "http",
            "url": "https://hooks.example.com/tool-use",
            "headers": {
              "Authorization": "Bearer $MY_TOKEN"
            },
            "allowedEnvVars": ["MY_TOKEN"]
          }
        ]
      }
    ]
  }
}
```

Claude Code POSTs the event JSON to `url` and fills the `Authorization` header from the `MY_TOKEN` environment variable. Keep `MY_TOKEN` in `allowedEnvVars`, since only variables listed there are resolved and any other reference remains empty.